A backend developer at a small logistics company has been asked to set up a managed Postgres database for a new shipment-tracking service. She would like one tool in her Claude setup that covers making the database, connecting to it, and working with the rows inside it.

The Claude plugin marketplace on claude.com lists a plugin that fits this job, named Cloud SQL PostgreSQL. Its description reads: "Create, connect, and interact with a Cloud SQL for PostgreSQL database and data." Those three verbs match her three needs: creating the database, connecting to it, and interacting with the database and the data it holds. The listing is marked Anthropic verified.

To get it, she opens the plugin's page at https://claude.com/marketplace/plugins/cloud-sql-postgresql, which carries an "Install in" entry and showed 2,520 installs.